Every night, a crop-planning app's test harness builds its environment from scratch and deletes it afterward. The developer wants to include linking a Claude workspace to the company's Google Cloud Storage bucket, then removing Anthropic's record of that bucket during teardown.

That teardown won't work with customer-owned storage in Enterprise Frontier Safeguards (EFS, in beta). The record is called External Storage in the Admin API and a storage destination in the Claude Console. After the first successful attach request, it can't be deleted. The same holds in the Console once you save or create a workspace with the bucket selected. From then on, no other Anthropic organization can use that bucket for customer-owned storage.

Keep the attach out of the nightly run. Before attaching, verify that the key or token, or the Console session, belongs to the organization whose workspaces will use the bucket.